The executor and the advisor are the two roles in the Claude API's beta advisor tool, and each has its own job. Most tokens are generated by the executor, the faster and lower-cost model named in the request's top-level `model`. The advisor, a higher-intelligence model named inside the tool definition, is consulted for planning. With `claude-sonnet-4-6` as executor and `claude-opus-5-5` as advisor, Claude Sonnet 4.6 produces the bulk of the tokens while Claude Opus 5.5 contributes planning.